**Decision Guide: Which Oneteam Tools Answer Which Question**

The Oneteam connector links Claude to the Oneteam Employee Experience Platform. Questions about how people are responding fall into three of its areas: the feed, the academy, and reports and analytics.

**How did people react to a post?** Use the feed and messaging area. Claude can read and search the social feed (`get_feed_messages`) and pull the comments and replies on any post (`get_message_comments`) to analyze the response.

**Does a follow-up need to go out?** The same area handles it. With `create_organisation_message`, an organisation message is either published or scheduled, and its audience is either everyone or a targeted group.

**Who is behind on training?** Turn to the academy area and `get_academy_progress`. Completion is tracked as starting, progressing, finished or overdue. Claude can report it for the whole organisation or for one course, down to the individual user.

**What courses exist, and what do learners think of them?** Listing and inspecting courses is covered by `list_academy_courses` and `get_academy_course`. Learner feedback is read through `get_course_feedback`.

**Is engagement rising or falling?** This belongs to reports and analytics, where Claude can query engagement metrics and user counts over time, along with per-community statistics. `get_analytics` is among the tools in this area.

**What did reviews or surveys show?** Performance reviews and survey results can be queried too, and the tools include `get_performance_report` and `get_survey_report`.

A single question may cross areas. A manager who sees overdue users on a course could read the learner feedback and then schedule a message for a targeted audience.